**The `Bearer` scheme for Claude API keys**

`Bearer` is the prefix that the Anthropic SDKs and the `ant` CLI put before your API key in their releases for API version `2026-10-21`. The key moved to a different header at the same time:

```text
# Before
X-Api-Key: <key>

# After
Authorization: Bearer <key>
```

The Claude API takes a key in either header. What needs updating is whatever reads or sets `X-Api-Key` along the way: proxies, gateways, and code in your program such as middleware, log filters, and test stubs. Foundry clients are an exception and send `X-Api-Key`.